**Reviewing before publishing**

Before an agent's work on a Webflow site is published, the user gets to look it over and change it, and manual control is available at any time. Whatever Claude builds by way of Webflow MCP, its direct connection to Webflow, appears in one place for this review. That place, per the Webflow listing on the Claude marketplace, is Webflow's visual editor.